**Q: What are my options for authenticating when I need to resume a Claude Agent SDK or Claude Code conversation owned by a different organization? Laptop and server both.**

Continuing another organization's conversation can cause a 403 error, so you need a credential from that organization. After unsetting any key or token from another organization, choose by where the code runs:

- **Your laptop:** sign in to that organization.
- **A workload, such as your server or a CI job:** use that organization's Workload Identity Federation settings.
- **No sign-in or federation settings for it:** use one of its Developer API keys.

All three routes assume you have access to the organization the conversation came from. Without that access, start a new conversation.